Processing satellite images of a large farm can take a quarter of an hour, and a crop-monitoring service lets code written by Claude request that work through `analyze_field`. The developer needs to know how long the application may take to reply.

This setup is programmatic tool calling on the Claude Messages API, and the code waits about 4 minutes for a tool result. The running results of async tools (`status: "running"`) aren't an option, because a call whose `caller` field names code execution can't be async.

For longer work, the application sends a final result inside that window, stating that the work continues:

```json
{ "type": "tool_result", "tool_use_id": "toolu_05", "content": "Job 8 is still processing. Fetch its output with get_field_report." }
```

Claude then gets the output from a later tool call, here the service's own `get_field_report` tool.